**The ingestion gate in Claude API cost control**

An ingestion gate is a check that input passes through before an application takes it into a model request. In Claude API cost optimization, token counting fills that role. It suits one workload shape in particular: user-supplied input with no upper bound on size. Counting the tokens at the point of entry lets the application control cost before an oversized submission is billed as input.